Code that expects to retrieve a company-level object above its Slack workspaces has nothing to retrieve in the Claude Tag API (beta; Claude Enterprise organizations only). The API holds IDs for Slack workspaces and channels that are set up, meaning that Claude Tag keeps a settings record for them. The layer that collects a company's workspaces together, which Slack calls an Enterprise Grid, isn't one of the API's resources and has no ID in it.